**Q: We build system text and tool definitions on every request, and turn two's usage shows no cache reads. What's the commerce-agents fix?**

That is the case the request row of `/review-commerce-agent` (commerce-builder plugin) looks for. The `anthropics/commerce-agents` reference pattern has four parts:

- static text and tools built once per process
- a context message per turn
- append-only history
- three cache marks

The code is in `commerce_common/prompt_assembly.py` and in `build_dynamic_context` in the role's `prompt.py`, where the role is shopping or merchant. A byte test in `tests/test_role_registries.py` is also part of the implementation. The plugin's commerce-prompt-caching skill covers the pattern.